**Detecting that earlier reasoning never reached the model**

An application that passes a Claude Mythos 5.1 or Claude Fable 5.1 conversation to an earlier model loses the thinking blocks from it. As of September 1, 2026, the API kept those blocks only for the producing model or a newer one and dropped them otherwise. To learn which blocks were dropped, add the beta header `thinking-binding-controls-2026-08-01` and read the response field named `input_transformations`.